One summary, written once a day, used to hold what Claude remembered about a user. Anthropic replaced that arrangement with individual items: what Claude remembers is now kept as separate entries, and every entry is sorted into a category, with Habits and People as two examples. The change applies to the Memory feature of the Claude product.